**The message `auto mode disabled by settings`**

Partway through a task, a Claude Code session can drop out of auto mode, the permission mode that relies on classifier review instead of routine prompts, and show `auto mode disabled by settings`. Releases earlier than v2.1.251 didn't switch mid-session; they stayed in auto mode to the end of the session. From v2.1.251 on, the message means that an administrator's block has arrived at the session through an admin-deployed source. The block is `disableAutoMode` with the value `"disable"`.